`disableClaudeAiConnectors` is a Claude Code setting that switches off the claude.ai connectors (MCP servers added through claude.ai) that Claude Code fetches on its own. Set it to `true` in any settings scope:

```json
{
  "disableClaudeAiConnectors": true
}
```

Claude Code does that fetching itself in terminal, VS Code, JetBrains and Agent SDK sessions. The setting has a limit: in cloud sessions the cloud host passes the connectors in, and those connectors stay on when `disableClaudeAiConnectors` is set.